"AI should assist teachers, and teachers' needs should drive the use cases of AI." This view casts AI as support for educators rather than a replacement for human teaching, and it calls for close work with teachers, administrators and literacy coaches because they are nearest to students. The speaker is Ran Liu, Chief AI Scientist at Amira, quoted in Anthropic's case study on how Amira Learning uses Claude in its reading technology.